**Q: I swapped in fresh retrieved documents halfway through a Claude conversation, and the next request came back with a 400. What could cause that?**

Check whether you are using a Claude model with preserved thinking. On those models, a Messages API request that edits earlier content can get a 400 error when it sends thinking blocks back. Replacing documents earlier in the prompt is such an edit. With prompt caching, a change like this invalidates that cache segment and everything after it, but on models with preserved thinking it can also make the request fail.

During a conversation on those models, leave the earlier content as it was and send the changes in a new message. Appending a turn without touching earlier content also lets the request reuse the previously cached segments.